A webinar producer wants a branded meeting view with speakers in full-width tiles, plus a name tag on the host's own camera at the same moment. A colleague suggests also running a second whole-meeting layout alongside the first. She asks her developer which combinations are possible.

The Layers API reference in the Zoom plugin's zoom-apps-sdk skill (anthropics/knowledge-work-plugins) answers both parts. In the Zoom Apps SDK Layers API, only one immersive context can run at a time, so the colleague's second whole-meeting layout is ruled out. Camera Mode, the overlay on the user's own camera feed, can run simultaneously with Presentation mode, which is the `immersive` view with the `rectangle` cutout. Her branded tiles and name tag match that pairing.

The two modes are started with these calls:

```javascript
// Presentation mode
await zoomSdk.runRenderingContext({ view: 'immersive', defaultCutout: 'rectangle' });

// Camera mode
await zoomSdk.runRenderingContext({ view: 'camera' });
```